**Making SSH sessions pick up a changed proxy or CA variable**

You edited a proxy or CA variable in `~/.zshenv`, `~/.bashrc` or another file outside `settings.json` on your Linux remote machine, and you want Claude Desktop SSH sessions to use the new value. The remaining step interrupts running tasks, so plan for that. The `~/.claude/remote/` folder stays in place and isn't deleted. Quit Claude Desktop, then end the processes that belong to the helper program Desktop runs on that machine.